A documentary studio's Node.js research tool streams long interview outlines from Claude. The team told the SDK to tolerate 15 quiet minutes, yet a 5-minute ceiling still seems to be in force.

A second limit is involved. `streamIdleTimeout` in the Anthropic TypeScript SDK controls how long a started stream may go without data, with a default of 5 minutes. On Node.js, `fetch` has a separate 5-minute limit of its own. Allowing 15 minutes means raising both, and Node's limit is raised by passing an `Agent` from `undici` version 7 through `fetchOptions`:

```typescript
import Anthropic from "@anthropic-ai/sdk";
import { Agent } from "undici"; // version 7

const client = new Anthropic({
  streamIdleTimeout: 15 * 60 * 1000,
  fetchOptions: { dispatcher: new Agent({ bodyTimeout: 15 * 60 * 1000 }) }
});
```

The first option is the SDK's limit and `bodyTimeout` is Node's. Both values here equal 15 minutes in milliseconds.